Claude for Manufacturing is a Claude plugin made up of 17 skills and four connectors. According to Anthropic's changelog, it drafts three kinds of documents: quotes, quality reports, and supplier requests. It produces these drafts from the systems that a company already runs, and it can be installed on Claude's Team and Enterprise plans.